**Q: Our pilot modernization used more tokens than I'd like. How do I trim that before scaling up?**

Let the pilot's measurements direct you. Anthropic's guide "How to prepare for AI-driven code modernization projects" advises finding the parts of the agentic workflow that consumed the most tokens and considering how to make them more efficient. One specific technique is ordering the checks: move compute-heavy verification signals behind cheaper gates, so the heavy ones run only once the easier checks have passed. You don't have to do this analysis unaided. The guide says that if you give Claude access to both the workflow and the pilot data, it can do much of the analysis with you.